A fresh tunnel token for Claude Platform MCP tunnels (research preview) takes one edit and one upgrade when the stack was installed through Anthropic's Helm chart with programmatic access. Raise a number in `values.yaml` by one, for instance from `"1"` to `"2"`, keep the quotes, and upgrade the release so that the rotation is carried out. The setting to raise is `tunnel.tokenVersion`.

```yaml
tunnel:
  tokenVersion: "2"
```